Amara, a product manager for internal tools, wants to know whether people take her team's skill home whole or just grab one template from it. Until now she has guessed from hallway comments.

Every `claude_skill_downloaded` activity in the Claude Compliance API feed states this. The activity records a member explicitly downloading a skill's files to their device, and she can request those entries alone:

```
GET /v1/compliance/activities?activity_types[]=claude_skill_downloaded
```

Two required fields matter for her question. `skill_id` identifies the skill that was downloaded. `download_kind` says how much was taken: "bundle" for the whole bundle, "file" for one file, "instructions" for only the instructions, or "unspecified". Amara keeps the entries with her skill's `skill_id` and counts them by `download_kind`. Background syncs to the Claude apps and in-app viewing are not recorded, so they don't enter her totals.